`Anthropic()`, imported with `from anthropic import Anthropic`, creates the Python SDK client that exposes `client.messages.count_tokens`. Passing the contents of `CLAUDE.md` as a user message returns an object, and that object's `input_tokens` attribute holds the file's token count. The number is specific to the model named in the call, here `claude-opus-5-6`.

```python
from anthropic import Anthropic

client = Anthropic()
resp = client.messages.count_tokens(
    model="claude-opus-5-6",
    messages=[{"role": "user", "content": open("CLAUDE.md").read()}],
)
print(resp.input_tokens)
```